**Zoom JWT apps after June 2023**

*I inherited an old Zoom JWT app. I heard those were all shut off in June 2023, so ours must be dead already?*

Not quite. June 2023 is when Zoom's JWT App Type was deprecated. According to the zoom-oauth skill in the partner-built Zoom plugin, no new JWT apps can be created, while existing apps still work but will eventually be sunset. So your app may still run, yet it has a limited future. The skill advises migrating to Server-to-Server (S2S) OAuth or User OAuth. For server-to-server automation, S2S OAuth is the stated replacement, and the skill notes that token behavior is different there. User OAuth suits apps that Zoom users authorize.